A technical recruiter at an investment bank has been told to hire builders for an AI agent program, with no word on how many people or which skills.

Anthropic's financial services guide to building autonomous AI agents suggests a core technical team, sized in FTE (full-time equivalents):

- AI/ML engineer, 1-2 FTE, with LLM experience, Python and some financial markets knowledge.
- Cloud engineer, 1 FTE, AWS certified, with financial services cloud experience.
- Integration developer, 1-2 FTE, with experience in capital markets systems, FIX protocol and REST APIs.
- Platform engineer, 1 FTE, with experience in DevSecOps and financial services compliance.

The guide explains the mix by saying that AI expertise alone isn't enough. Success depends on professionals who can translate that expertise into compliant, production-ready systems that meet institutional standards.